An admin at a warehouse robotics software firm flagged a client as qualified, saw **Pending** in the Claude Console, and refreshed. The label vanished, and no success badge replaced it. He wonders whether the submission was lost.

For Enterprise Frontier Safeguards (EFS) on Claude Platform, the Console displays **Pending** or **Rejected** on a user profile but shows nothing for an approval. Waiting for a badge won't help.

Anthropic usually reaches a decision within seconds, so a quick change is normal. Marking doesn't guarantee the result: Anthropic can still decline a customer the firm marked.

To confirm an approval, he or a developer retrieves the profile through the API with `GET /v1/user_profiles/{id}` and reads `programs.efs`. A `programs.efs.status` of `active` means the client is approved.